Shoppers at an online store are complaining that paying takes too long. Ana, the on-call engineer, needs to find out why response times keep jumping, and she would rather not hand-write queries against several data sources.

In Grafana's Claude-powered intelligent assistant, she can ask in plain language. Anthropic's article on agentic coding gives this exact example question:

"What's causing latency spikes in the checkout service?"

As the article describes it, Claude then does four things automatically. It identifies the relevant metrics, constructs appropriate queries in the PromQL and LogQL query languages, correlates data across systems, and presents actionable insights. Ana supplies the question, and the assistant handles the query construction and cross-system correlation that, per the article, previously demanded specialized query language expertise.